For metrics, a Claude plugin for observability data provides `metrics__list_v1`, `metrics__metric_details_v1` and `metrics__range_query_v1`. Logs are covered by `get_logs_v1`, traces by `get_traces_v1`, and schemas by `get_schemas_v1`. These six tools account for part of the 16 that the Claude marketplace lists for the Coralogix plugin, which is meant for exploring and debugging Coralogix data.